**Diagnosis header versus `input_transformations`**

The diagnosis header and the `input_transformations` field can both accompany a Claude API response in which preserved `thinking` blocks were dropped, but their standing differs. The header is best-effort and unpublished, and it may be missing although a drop took place. The body field is the contract, so monitoring belongs there. The field requires the beta `thinking-binding-controls-2026-08-01`; without it, the response has no `input_transformations` and drops are silent.